# Questions and Answers: The JSON Shapes Behind Claude Tool Use

These answers cover tool use in the Claude Messages API when requests are written by hand in raw HTTP or cURL, with `claude-opus-5-6` as the model.

**What goes into a tool definition?** Three fields: `name`, `description` and `input_schema`. The schema describes the arguments through `type`, `properties` and `required`.

```json
{
  "name": "get_weather",
  "description": "Get current weather for a location",
  "input_schema": {
    "type": "object",
    "properties": {
      "location": {"type": "string", "description": "City name"}
    },
    "required": ["location"]
  }
}
```

**How does a tool call appear in the response?** It arrives as a `tool_use` content block with four fields, `type`, `id`, `name` and `input`:

```json
{"type": "tool_use", "id": "toolu_abc123", "name": "get_weather", "input": {"location": "Paris"}}
```

**Is that block always alone in the assistant turn?** No. A text block such as "Let me check the weather." can share the turn, so client code should filter the `content` array by `type`.

**Which role carries the tool's output?** The `user` role does. The message's content array contains a `tool_result` block, and the output sits in that block's `content` field:

```json
{"role": "user", "content": [
  {"type": "tool_result", "tool_use_id": "toolu_abc123", "content": "72°F and sunny"}
]}
```

**What links a result to its call?** The identifier does. The value in `id` on the `tool_use` block is copied into `tool_use_id` on the `tool_result` block. The field names differ between the two blocks, while the value, `toolu_abc123` here, is identical.